**`ENABLE_MEMORY` in Anthropic's Agent SDK workshop**

`ENABLE_MEMORY` is the Stage 3 setting in Anthropic's Agent SDK workshop that adds cross-session memory: you close the terminal, run the agent again tomorrow, and it still knows your preferences. That kind of memory needs a persistence layer. The setting is not what lets an agent follow the current conversation. Within-session memory works at every workshop stage with no toggle, because `ClaudeSDKClient` in the Claude Agent SDK for Python preserves conversation history while connected.